**We just installed the corporate-legal plugin from claude-for-legal and haven't given it any old consents. I assume `/written-consent` falls back on a standard template?**

It doesn't do so on its own. The written-consent skill has a no-precedent hard stop that applies when two conditions are both true. First, no consents repository is configured under `## Board & Secretary` in the practice profile. Second, no seed consent has been provided, meaning none was uploaded in the session and none is referenced in the Consent format section with resolution, recital and authorisation language extracted from a specific seed. In that case the skill tells Claude to stop before drafting: no Step 1 intake, no generic template, and no filler format to "get started". Claude shows a notice and waits for the user's explicit choice.